**Working with stored sessions and testing a custom adapter (Python Agent SDK 0.1.64)**

Listing sessions, reading their messages and forking them through a session store became possible with 9 async helper functions in Claude Agent SDK for Python 0.1.64. Three of the nine are `list_sessions_from_store`, `get_session_messages_from_store` and `fork_session_via_store`. Anyone writing a third-party adapter for the `SessionStore` protocol also received a way to test it in that release: a harness covering 13 contracts, located at `claude_agent_sdk.testing.run_session_store_conformance`.